**Q: Render on every token, or batch? Browser front end, streamed Claude response.**

Consider batching. The advice for web UIs that display a streamed Claude response is to buffer a few tokens before rendering, which avoids excessive DOM updates. A `content_block_delta` event fires for each token or chunk, so rendering on every event changes the page that often.

If your server relays the stream from the Anthropic TypeScript SDK with `new Response(stream.toReadableStream())`, the browser can rebuild it with `MessageStream.fromReadableStream(res.body!)`. Append each string from `.on("text")` to a small buffer, render once a few tokens have built up, and render the remainder when the stream ends. That relay forwards every event, thinking and tool calls included, so send only the text if users shouldn't see those.